A designer, Yuki, is labeling the interface of a project management tool that integrates the Claude Agent SDK. The tool has a dropdown for choosing an assistant, a menu titled "Agents", and a helper that customers already know as Scout. She needs to know which wording she may use, and whether Claude must be mentioned at all.

For partners integrating the Agent SDK, Claude branding is optional, so she could leave it out. If she does reference Claude, three forms are allowed:

- "Claude Agent", the preferred form for dropdown menus
- "Claude", when it appears within a menu already labeled "Agents"
- "{YourAgentName} Powered by Claude", for a product with an existing agent name

Yuki's dropdown can read "Claude Agent", the entry under "Agents" can read "Claude", and the helper can become "Scout Powered by Claude".